`/v1/agents` is the call that checks whether the standard setup steps for workload authorization grants (beta) fit a self-hosted Claude Managed Agents server. List agents through the API, then find the call's `request` line in a server's `info`-level log. Status `200` with no `workspace` field means you can go on. For a missing line or another status, fix the call or log level and retry. With a `workspace` field, stop, because the steps can open other hosts; see the `config.mcp.allowed_hostnames` rules in your release archive's documentation.